# Checklist: survey Windows devices before naming a per-user SSH client in Claude Desktop

Claude Desktop 4.4212.0 or later can make SSH remote session connections through an OpenSSH client under a user's `AppData\Local` folder, named by a `sshClientPath` value that starts with `%LOCALAPPDATA%\`. Use this only on single-user devices, and prefer Program Files where packaging allows, because the user and programs running as the user can replace a client under `AppData\Local`. Work through these checks before you deliver the policy.

**1. Who runs the app?** The per-user client connects only while Claude Desktop has no administrator rights. Three situations give the app those rights:

- Someone starts it as administrator.
- It runs under the built-in Administrator account.
- The user is an administrator and User Account Control is turned off on the device.

**2. What launches the app?** A service, a scheduled task, or an SSH session can also leave Claude Desktop with administrator rights when it starts the app. List any such launcher in your fleet, since those rights block the per-user client.

**3. Where do profiles live?** Claude Desktop refuses a profile folder that is a UNC path. Fleets that use profile containers should try the setup on one device before going wider.

**4. What does application control allow?** Allow both the client and the `ssh-keygen.exe` in the same folder. The result of a block depends on which files it covers:

- With the client blocked, Claude Desktop's built-in SSH client tries the connection, and `ssh.log` records that the program gave no answer.
- With `ssh-keygen.exe` blocked as well, the connection fails.

On the pilot device, read `ssh.log` in the logs directory even when the session connects, because the built-in client may have made that connection in place of a blocked per-user client.